`CreateZoomVideoSDKObj()` is the C++ function that returns the main object of the Zoom Video SDK for Linux, a pointer of type `IZoomVideoSDK*`. As the Zoom plugin's Video SDK Linux guide describes it, the SDK gives access to features through a singleton hierarchy. This object is the main SDK singleton, and the helpers for specific features are retrieved from it afterward.

```cpp
// Main SDK singleton
IZoomVideoSDK* video_sdk_obj = CreateZoomVideoSDKObj();
```